The tunnel stack for MCP tunnels in Claude Enterprise includes the tunnel client (`tunnel-client`), the setup component (`setup`), and the stack's proxy (`mcp-proxy`). On the network, it asks for two things: DNS and a defined set of outbound connections. Those connections go to Anthropic hostnames, to your MCP servers, and, for install, upgrade, and verification, to registry and signature-check hosts. The stack needs no inbound firewall rules.